**Decision guide: which variances need investigation?**

When Claude prepares an income statement with the `/financial-statements` skill from Anthropic's finance plugin, a material variance is one large enough to require investigation. The skill lists four common ways to define that line.

- **Fixed dollar threshold.** Flag any variance above a set amount, for example $50K or $100K.
- **Percentage threshold.** Flag any variance above a set percentage, for example 10% or 15%.
- **Combined.** Flag a variance when either the dollar threshold or the percentage threshold is exceeded.
- **Scaled.** Give different line items different thresholds, according to their size and volatility.

For thresholds that vary with line size, the skill offers these examples, which each organization should adjust:

| Line item size | Dollar threshold | Percentage threshold |
|---|---|---|
| > $10M | $500K | 5% |
| $1M - $10M | $100K | 10% |
| < $1M | $50K | 15% |

Once a variance counts as material, the skill directs Claude to quantify it in dollars and percent and to label it favorable or unfavorable. Claude then decomposes it into drivers, writes a narrative of the business reason, and assesses whether it is temporary or marks a trend change. The sixth step is to note any action required, such as further investigation, a forecast update or a process change.

Flagged items go into a material variance table whose columns are line item, dollar variance, percentage variance, direction, preliminary driver and action. That listing, with its investigation flags, is one of five outputs. The others are the formatted income statement with comparisons, a key metrics summary, suggested follow-up questions for unexplained variances, and an offer to drill into any specific variance with `/flux`.

The skill is not financial advice, and its statements should be reviewed by qualified financial professionals before they are used in reporting or filings.